**New to the Claude Tag API: what will this request body do to my Bundle?**

```json
{"repositories": ["acme/web", "acme/api", "acme/web"]}
```

*It's for Update Bundle Repositories. Will Claude sessions already in progress notice?*

That body replaces the write access list with `acme/api` and `acme/web`. Order, letter case, and repeats are ignored, so the duplicate is harmless. Because `read_only_repositories` is absent, the read-only list stays as it is.

Each list has three possible outcomes. A list of entries replaces it, an empty list or `null` clears it, and omitting the field changes nothing in it.

Running sessions do receive the update, though not immediately. Note that this API is in beta and available to Claude Enterprise organizations only.